**Q: What data do we need on people who fail screening, and why bother if they never enter the study?**

The example text in Section 5.4 of the NIH-FDA Phase 2/3 clinical trial protocol template says a minimal set of screen failure information is required. Screen failures are participants who consented but did not meet one or more required criteria during screening. The minimal set includes demography, screen failure details, eligibility criteria and any serious adverse event (SAE). Three purposes are given: ensuring transparent reporting of screen failure participants, meeting the Consolidated Standards of Reporting Trials (CONSORT) publishing requirements, and responding to queries from regulatory authorities. The template, whose example text can be customized, is included in the clinical-trial-protocol skill in Anthropic's anthropics/healthcare repository.